Every question put to a board-game rules referee carries the same 200,000 tokens of rulebooks and errata. On Claude Fable 5.1, at $10 per million input tokens (MTok), that block alone costs $2 a question, and the developer has begun trimming rules by hand to save money.

Prompt caching suits repeated content like this. On Claude Fable 5.1, storing content in the cache costs more than ordinary input, and reading it back costs far less:

- A 5-minute cache write is $12.50 / MTok, or $2.50 for the rulebooks.
- A 1-hour cache write is $20 / MTok, or $4.
- A cache read is $0.25 / MTok, or $0.05.

One 5-minute write followed by nine reads comes to $2.95, against $20 for ten uncached questions. A write that is never read costs more than plain input would have.